Claude Desktop on Windows may run an administrator's chosen SSH program to read the user's SSH configuration and to run the session's terminal, yet make the connection itself with its built-in SSH client. This occurs when `sshTransport` is unset or `auto`, the program isn't Microsoft OpenSSH 9.4 or later, and its path doesn't start with `%LOCALAPPDATA%\`. The setting that holds the program's path is `sshClientPath`.